**The three things an MCP server can offer**

An MCP server is not limited to tools. It can offer three kinds of things to the apps that connect to it. Tools let Claude take actions and fetch data. Resources are data, such as a document. Prompts are saved messages.

The MCP specification tells these three apart by asking who decides to use each one. In Claude Code, Claude calls tools, a person attaches resources, and a person sends prompts. Put another way, tools cover what Claude does and what Claude looks up, while resources and prompts cover what a person hands to Claude.

This division shows up as soon as an app connects. Both Claude Code and the Claude app can connect to an MCP server and ask it for a list of everything it has. The tools on that list go to Claude. Claude reads the description of each tool and calls a tool when the task at hand needs it. A person can ask Claude to use a particular tool, but cannot run the tool directly like a command. Resources and prompts go into menus, where the person can attach a resource to a message or send a prompt without typing it out. In Claude Code there is one exception to the pattern, because Claude can also find and read resources on its own.

A meeting-room server illustrates all three kinds. The tool `book_room` books a room when Claude calls it, an event agenda is a resource that a staff member attaches, and a team's weekly booking request is a prompt that someone picks from a menu.